Not every `403` that Claude reports in Claude Tag points to a repository access problem. Before working through the usual checks on organization links, channel grants, and the **Read-only** level, read the error text. If it names a GitHub Actions operation, it is a separate error that reveals nothing about repository access. One such message is "repository_dispatch is not permitted for this session type."